**Q: I came across `BetaManagedAgentsSessionThreadStats` in the Claude API's Managed Agents types. "Stats" could mean almost anything. What kind of numbers is it for?**

Timing. `BetaManagedAgentsSessionThreadStats` is a beta Managed Agents object described as "Timing statistics for a session thread." Its scope is a single session thread, one of the threads that the beta sessions API addresses under `/v1/sessions/{session_id}/threads`.

The name is easy to confuse with that of a sibling object, `BetaManagedAgentsSessionThreadUsage`. That object covers token counts, specifically a thread's cumulative token usage across all turns. When you want timing figures for a session thread, the Stats object is the relevant one, and when you want tokens, look to the Usage object.